Priya wrote two sets of reusable instructions for Claude Code. One makes replies terse, which is her personal taste wherever she works. The other defines how her game studio wants bug write-ups formatted, and her colleagues keep asking her to send it over chat.

Both are output styles, meaning markdown files of saved instructions that change Claude's role, tone, and output format. The folder decides who gets them. A file in `~/.claude/output-styles/` is a user-level style, available to her in every project, so the terse one belongs there. A file in `.claude/output-styles/` inside the repository is a project-level style that she can commit and share with her team, which fits the bug write-up format.

If the studio also runs Claude Agent SDK agents, the user-level style loads with the `user` setting source and the project-level style with the `project` source.